**Which block type marks a file as a PDF for Claude**

Each content block in a Claude API message states what kind of content it holds through its `type` field. A picture is labeled `"image"`, and a written instruction is labeled `"text"`. A PDF gets neither of those labels. When code that previously sent images is changed to send a PDF, the outer `type` of the file's block becomes `"document"`, as this Python line from such a block shows:

```python
"type": "document",
```